**Q: Our swaps clearing account in TRES won't zero out. Can the TRES Finance plugin for Claude Code fix that, and will it change values without asking me?**

The skill for this job is `tres-asc845-swap-reprice-skill`. It reprices the inflow legs of swaps under ASC 845 (Nonmonetary Transactions) so that a swaps/trade clearing account nets to zero.

It doesn't change values unprompted. First, the skill queries the subtransactions via MCP (Model Context Protocol). It then runs Python scripts bundled with the skill to produce a preview and to plan the mutations, meaning the changes it intends to write. The new values are applied with `setManualFiatValue` only after you confirm.